Passing `vaultIDs` when creating a Managed Agents session supplies it with MCP credentials, since a vault is the object that stores them. The argument is an array of vault IDs. In the Claude PHP SDK example below, the agent is given by ID and version through `BetaManagedAgentsAgentParams`, a beta class imported from `Anthropic\Beta\Sessions` and not from `Anthropic\Beta\Agents`. The example assumes SDK 1.0.0 or later, as earlier releases need `type:` on most `::with()` calls.

```php
use Anthropic\Beta\Sessions\BetaManagedAgentsAgentParams;

$session = $client->beta->sessions->create(
    agent: BetaManagedAgentsAgentParams::with(
        id: $agent->id,
        version: $agent->version,
    ),
    environmentID: $environment->id,
    asyncTools: ['type' => 'enabled'],
    vaultIDs: [$vault->id],
);
```